The `jwks.url`, `jwks.discovery_base` and `issuer_url` fields of Workload Identity Federation on Claude Platform share three rules whenever Anthropic connects to the address they hold. The scheme is `https`. The port is `443`, written out or left as the default. The host is a public DNS hostname resolving to public IP addresses, never an IP literal. JWKS stands for JSON Web Key Set, the issuer's keys. A violation yields `400 invalid_request_error`, with the offending field named at the start of the message:

```text
issuer_url: url must use https scheme
```